For a Node-based language-tutoring site, a developer needs his TypeScript backend to reach Claude Opus 4.6 on Amazon Bedrock through US regions. He isn't sure which package to import or how the region option is spelled.

The package is `@anthropic-ai/bedrock-sdk`, whose default export `AnthropicBedrock` calls the `bedrock-runtime` endpoint. Because models numbered 4.6 or lower don't support API version `2026-10-21` on Bedrock, the default in the latest SDK, he installs with `npm install @anthropic-ai/bedrock-sdk@0`.

```typescript
import AnthropicBedrock from "@anthropic-ai/bedrock-sdk";

const client = new AnthropicBedrock({
  awsRegion: "us-west-2"
});

const message = await client.messages.create({
  model: "us.anthropic.claude-opus-4-6-v1",
  max_tokens: 256,
  messages: [{ role: "user", content: "Hello, world" }]
});
```

The constructor option is camel-cased as `awsRegion`, while the request field is `max_tokens`. Starting the model ID with `us.` chooses the US regional endpoint (CRIS), which routes traffic through that geography, and `us-west-2` is a region it covers.